Advisors who want plain-language answers from their client, portfolio, and performance data can look to a plugin in the Claude marketplace that links Claude to that data. According to the marketplace entry, the connection removes the need to move between screens or look records up by hand. The plugin is named Black Diamond, and its tagline reads "Client, portfolio, and performance data for advisors."